A wedding-planning assistant on `claude-opus-5-6` checks the couple's calendar through the app's own function and reads caterers' menu links. Usually the menu is simply read, but one response stops early with the calendar call pending and no menu content.

Web fetch on Claude Platform is a server tool: the API fetches content during the request and inserts the results into the conversation. The developer runs nothing and returns no `tool_result` for it. The calendar function is a client tool, which the app runs itself.

The early stop is the one exception. When Claude calls web fetch and a client tool in the same group of parallel tool calls, the API returns `stop_reason: "tool_use"` before the fetch has run. The app should run the calendar lookup and send back the client `tool_result` blocks, and the API then runs the fetch. No result for the fetch needs to be supplied by the app.